**How to turn off Anthropic Human Review for a Claude Platform workspace**

Anthropic Human Review lets a small, specialized group of approved Anthropic reviewers look at what automated safety monitoring detects in your prompts and responses. New workspaces on Anthropic-managed storage have it on by default. These steps apply to Claude Platform with Anthropic-managed storage.

1. **Get access.** The ability to turn review off on Anthropic-managed storage comes from Enterprise Data Controls, a beta feature. If your enterprise organization is eligible, accept the terms from the Programs page in the Claude Console. The same acceptance also grants Enterprise Frontier Safeguards, which lets you bring your own storage and do your own review.

2. **Check what depends on review being on.** App Attest won't work in the workspace once Anthropic Human Review is off. Claude Managed Agents dreams stop in that workspace, and both new and existing Managed Agents sessions can stop too.

3. **Open the setting as an Organization Admin.** Go to the Data retention page at platform.claude.com/data-controls/retention and configure Anthropic Human Review for the workspace.

4. **Allow time.** The change may need up to 2 hours before it applies.

5. **Cover future workspaces if needed.** On that same Data retention page, set a workspace policy to enforce Anthropic Human Review settings across the new workspaces that your organization creates.

Anthropic's reviewers access workspace data only while Anthropic Human Review is on, so their access under this process ends once the change has applied.